**The Encryption keys control in the Claude Console**

**Encryption keys** is a Claude Console control that can be missing for a platform offering Enterprise Frontier Safeguards (EFS) to its customers. Check two things: that you have the Organization Admin role, and that **Organization** is selected on the **Data retention** page. If the control is still missing a day after you got access to EFS, ask your Anthropic account team or contact support at https://support.claude.com/en/articles/9015913-how-to-get-support.